**Comparison: a link roundup versus a Field monitor digest in Claude Managed Agents**

A plain link roundup lists what each site published. The prompt of the Field monitor quickstart agent, which writes a weekly brief on a technical topic, asks for a different document.

| Question | Link roundup | Field monitor prompt |
|---|---|---|
| How are items grouped? | By site | By theme, not by source |
| What is a heading? | A count or a label | The claim or shift |
| How many links per group? | All of them | The 2-3 strongest sources |
| How does a group end? | With the last link | With a "so what" line |
| Where are notable people? | Scattered through the links | In a separate list |

**Headings.** The prompt supplies its own contrast: "inference-time scaling beats more params for reasoning" is the style it wants, and "5 papers about o-series models" is the style it rejects.

**Cluster contents.** A one-paragraph synthesis comes first, then the sources. The closing "so what" line answers a practical question: does this change how a builder should do something today, or is it lab-only?

**People.** The "who to follow" delta stands apart from the clusters. It identifies whose posts drove the most discussion in the window, using three measures: HN points, citations and RT velocity.

**What is worth including.** The prompt says "Be ruthless about signal" and explains the term with two opposing cases. On the noise side is a paper that restates a known result with a new benchmark. On the signal side is a blog post saying "we shipped this in prod and here's what broke".